**Claude Slides: how a request becomes a deck**

Claude Slides is the feature that turns a request in a conversation with Claude into a slide deck. It does not need a special entry point: any conversation will do, whether on the web, in the desktop app, in the mobile app, or in Claude Code. The deck opens beside the conversation, and from there it can be edited, presented and downloaded.

The quality of the deck depends on context. A strong request states the deck's purpose and its readers, then supplies two kinds of material. The first is information: attached files such as a memo or meeting notes, or the name of the project or connected tool that holds them. The second is design: a past deck you like, or the name of your design system.

Three starting points are common:

- **A document or notes.** A strategy memo becomes a 10-slide deck for a leadership review, with one slide for each recommendation.
- **Numbers in a connected tool.** Claude pulls Q3 revenue, new customers and churn from a CRM and builds a quarterly review.
- **An existing deck.** Last quarter's board update serves as the pattern and is rebuilt with new numbers from a spreadsheet.

The amount of detail in the request also shapes what happens next. Given a lot of information, Claude may get straight to work on the slides. Given a shorter request, it may first ask a few questions or share a short outline for you to respond to. A one-line request for "a deck about Q3" may therefore come back as questions, while a request with the memo attached, the audience named and the slide count set may go directly to building.